Consistent review insights with a good signal-to-noise ratio won over even the most discerning engineers at Brex, by the account of the company's Principal Engineer Jarrod Ruhdland. He noted that this happened on a tech stack that AI had repeatedly found difficult to grasp. His remarks, quoted in a customer case study from Anthropic, were about Greptile, whose AI agents review pull requests and are built on the Claude Agent SDK.